To build its operations dashboard, a bike-share company logs the identifier of each Claude API reply in JSON form. The Go developer currently takes the entire response text and cuts the piece out with a regular expression, which is fragile and hard to read.

A property that the Anthropic Go SDK's response struct already defines has a matching entry under the struct's `JSON` field. Calling `Raw()` on that entry returns the property's raw JSON as a string. With `message` as the result of `client.Messages.New()`, the regular expression shrinks to one line:

```go
rawID := message.JSON.ID.Raw()
fmt.Println(rawID)
```

The pattern is `message.JSON`, then the entry for the property, then `Raw()`. It works for properties the struct knows about. For one that the struct lacks, the lookup goes through a map instead: `message.JSON.ExtraFields["my_field"].Raw()`.